The what-if-the-detective-built-this skill, part of Lex's "What If the Detective Built This" plugin in the Claude marketplace, names a concrete situation for loading it. Its description says to load it when a partner reports a jump in signups, sales or traffic but the user's own activity records disagree. The condition has two halves: the partner's reported increase and the conflict with the user's records.